For gateways and proxies in front of the Claude API, the Rate Limits API serves as the place to fetch current limits. The recommended pattern has two reads: one when the gateway starts and another repeated on a schedule. This replaces hardcoded numbers, which drift from the real limits when Anthropic adjusts them. The endpoints belong to the Claude Admin API, so the process that fetches the limits needs Admin API credentials.